**Is there a single feature list covering Claude on Google Cloud, or does each offering get its own?**

Each gets its own. Claude Models on Google Cloud (Anthropic managed) and Claude Models on Google Cloud (Google managed) both have a feature support section on their respective pages, and that is the place to read about one offering as a whole.

For a question about one feature, start from the feature instead. Find its page through the Features overview and read the **Availability** section, which names every offering that supports the feature. That lets you see in one place whether the Anthropic managed offering, the Google managed offering, or both are listed.